**How do I pull the transcript of a local session through the Claude Compliance API, and will the newest messages come first?**

Use the endpoint called "Retrieve local session messages." It is a GET request that takes the session's identifier in the path:

```
GET /v1/compliance/apps/sessions/local/{local_session_id}/messages
```

Replace `{local_session_id}` with the ID of the session you want. The call reads the transcript of that one local session. As for order, the newest messages do not come first by default. The Claude Compliance API returns the transcript oldest-first by default, so the earliest message in the session appears at the start and later ones follow in sequence.